# Code review: listing telemetry destinations on Claude Platform on AWS

A pull request adds a shell command that lists the organization's telemetry destinations (OpenTelemetry export destinations) covering one workspace. It calls the beta endpoint `GET /v1/organizations/telemetry_destinations` on Claude Platform on AWS:

```bash
curl -G https://aws-external-anthropic.$AWS_REGION.api.aws/v1/organizations/telemetry_destinations \
    -d 'limit=5000' \
    -d 'page=1' \
    -d "workspace_ids=$TARGET_WORKSPACE" \
    -H 'anthropic-version: 2026-10-21' \
    --aws-sigv4 "aws:amz:$AWS_REGION:aws-external-anthropic" \
    --user "$AWS_ACCESS_KEY_ID:$AWS_SECRET_ACCESS_KEY" \
    -H "x-amz-security-token: $AWS_SESSION_TOKEN" \
    -H "anthropic-workspace-id: $ANTHROPIC_AWS_WORKSPACE_ID"
```

**Authentication: approved.** The regional host, the SigV4 signing string, the AWS keys, the session token and the `anthropic-workspace-id` header are right for Claude Platform on AWS.

**`limit=5000`: change.** The page size has to fall between 1 and 1,000. Use 1000 for the largest page, or drop the parameter and get the default of 20.

**`page=1`: remove.** `page` takes an opaque cursor, not a number. The first request omits it. Later requests pass the `next_page` value from the response before, until `next_page` comes back null.

**`workspace_ids`: rename.** The parameter is sent as `workspace_ids[]`, with the brackets, and holds at most 100 `wrkspc_...` IDs.

**Empty results: handle with care.** If `$TARGET_WORKSPACE` isn't a workspace of this organization, no destination matches, including those with `workspaces.type` set to `all`. An empty `data` array can therefore mean a wrong ID.

The corrected first-page request:

```bash
curl -G https://aws-external-anthropic.$AWS_REGION.api.aws/v1/organizations/telemetry_destinations \
    -d 'limit=1000' \
    -d "workspace_ids[]=$TARGET_WORKSPACE" \
    -H 'anthropic-version: 2026-10-21' \
    --aws-sigv4 "aws:amz:$AWS_REGION:aws-external-anthropic" \
    --user "$AWS_ACCESS_KEY_ID:$AWS_SECRET_ACCESS_KEY" \
    -H "x-amz-security-token: $AWS_SESSION_TOKEN" \
    -H "anthropic-workspace-id: $ANTHROPIC_AWS_WORKSPACE_ID"
```